The Context APIs of the Zoom Apps SDK (`@zoom/appssdk`) include five methods about the meeting. `getMeetingContext()` returns `meetingID`, `meetingTopic` and `meetingStatus`. `getMeetingUUID()` returns `meetingUUID`, and `getMeetingJoinUrl()` returns `joinUrl`. `getMeetingParticipants()` returns `participants`, where each entry has `participantId`, `participantUUID`, `screenName` and `role`. `getRecordingContext()` returns `cloudRecordingStatus` and `localRecordingStatus`.

```javascript
const context = await zoomSdk.getMeetingContext();
const { meetingUUID } = await zoomSdk.getMeetingUUID();
const { joinUrl } = await zoomSdk.getMeetingJoinUrl();
const { participants } = await zoomSdk.getMeetingParticipants();
const recording = await zoomSdk.getRecordingContext();
```